**An uncapped session stays uncapped**

A Claude Managed Agents session that is already running without a spend limit cannot be given one later. Its spending has no ceiling, and that remains true for the life of the session. Developers using the Managed Agents beta who may want a limit at any point therefore need to decide up front and supply it in the creation request, through the `budget` field of `sessions.create`.